**Q: Which values can I pass for effort when changing settings mid-session in the TypeScript Agent SDK? I figured it was just low, medium and high.**

There are two more levels. The `applyFlagSettings(settings)` method on the `Query` object returned by `query()` accepts `'low'`, `'medium'`, `'high'`, `'xhigh'`, `'max'` or `null` for its `effortLevel` key. Any other `Settings` key takes its normal value type or `null`, and every key is optional:

```typescript
applyFlagSettings(settings: {
  [K in keyof Settings]?: K extends 'effortLevel'
    ? 'low' | 'medium' | 'high' | 'xhigh' | 'max' | null
    : Settings[K] | null;
}): Promise<void>;
```

With `q` as your `Query` object, a call looks like `await q.applyFlagSettings({ effortLevel: "xhigh" })`. The method merges the values into the session's flag settings layer at runtime, and it is only available in streaming input mode.